**Finding your plugin's skill after loading it in Claude Code**

Suppose you built a plugin called `expense-reports`, added a skill at `skills/file-expense/SKILL.md`, and started Claude Code with the plugin loaded through `claude --plugin-dir ./expense-reports`. Look for the skill under a name that joins both parts with a colon, plugin first:

```text
/expense-reports:file-expense
```

Skills from other plugins loaded in a Claude Code session follow the same pattern, `/<plugin-name>:<skill-name>`.